**"Review Session Changes" in the Claude Code VS Code extension**

"Review Session Changes" is a command that the Claude Code extension for VS Code gained in version 2.1.334 on December 1, 2026. It opens the files Claude edited during a session together in one diff tab. A count of changed lines, added to the chat header, opens that view too. The same release renamed the "New Conversation" command to "New Session" and raised the limit on grouped sessions from 1,000 to 10,000 per project.